A live coding-tutor product pays extra for quick responses from its agent. The developer updates the agent to a newer Claude model, sends only the new ID, and later discovers that the quicker mode is no longer on.

In Claude Managed Agents (beta), the `speed` setting within the agent's `model` field controls this. The value `"fast"` runs the model in fast mode, at premium prices. An update to a new model replaces the whole `model` value, and when `speed` is missing from it, the setting is `"standard"`.

To keep fast mode on a model that supports it, the update must include the setting. In the Python SDK, where `agent` is the retrieved agent and `new_model_id` holds the ID of a model that supports fast mode:

```python
client.beta.agents.update(
    agent.id,
    version=agent.version,
    model={"id": new_model_id, "speed": "fast"},
)
```

The C# and Go SDKs call the setting `Speed`.